**Offloading of large tool outputs at a glance**

Offloading of large tool outputs moves an oversized tool result in Claude Managed Agents into a sandbox file and gives the agent a truncated preview plus the path.

| Property | Value |
|---|---|
| Configuration | None required |
| Tools covered | MCP (Model Context Protocol) tools and built-in agent tools |
| Trigger | More than 100,000 characters |
| Approximate size in tokens | Roughly 25,000 |
| Unit that is measured | Characters, not tokens |